**I read that Brainlabs got Claude Cowork out to around a thousand people, built hundreds of skills and added Managed Agents in Notion. I'm guessing their CTO didn't see that as the end point. Is that right, and what did he expect next?**

That's right. In Anthropic's Brainlabs case study, CTO Ben Vincent treated the media agency's setup of Claude Cowork, employee-authored skills and Managed Agents as the foundation rather than the finish line. "I think it's going to go so far beyond where we are now," he said. His prediction was that Brainlabs would have "a bunch of agents hosted in a variety of places." He expected those agents to expand the team's capabilities for the deep strategic work that grows its clients' businesses. This was his forecast, not a result the agency had already reached.